To repeat an agent run on a fixed weekly rhythm in Claude Managed Agents, the deployment states a schedule kind, a timing pattern and a time zone. Field monitor, the quickstart for weekly technical briefs, wants Monday at nine in the morning, Los Angeles time. It gets there with `cron` as the kind, `"0 9 * * 1"` as the pattern and `America/Los_Angeles` as the zone. Those three values sit under `type`, `expression` and `timezone`, and the block that groups them is called `schedule`.

```yaml
schedule:
  type: cron
  expression: "0 9 * * 1"
  timezone: America/Los_Angeles
```